Felix has regenerated his sign-in token three times. His Windows bot keeps printing "Still waiting..." and then gives up with "ERROR: Authentication timeout after 30 seconds," never hearing back from Zoom.

He is probably chasing the wrong cause. The Zoom plugin, a partner-built Claude plugin in Anthropic's knowledge-work-plugins repository, marks this Zoom Meeting SDK problem on Windows as critical. When the `onAuthenticationReturn()` callback never fires, its checklist states that 99% of the time the cause is a missing Windows message loop, not a problem with the JWT token. A different symptom, where the callback does fire but returns a non-success code, is handled separately with its own table of error codes. Since Felix's callback stays silent, he stops editing tokens and checks whether his program processes Windows messages while it waits.